CSV files for importing contacts into TRES Finance belong with `tres-import-contacts`, and CSV files for uploading wallets belong with `tres-wallets-upload`. Neither kind of file, nor general CSV parsing that has nothing to do with bulk transaction upload headers, is a reason to trigger the header skill. These exclusions are stated in the description of `tres-upload-tx-header-validation`, part of the TRES Finance plugin for Claude Code.